**Q: How should a QuickBooks aging pull be narrowed so that it fits? And what if the owner wants every line?**

The report-builder skill in Anthropic's small-business plugin tells Claude always to pass narrowing arguments, and it names three that matter:

1. A top-N cap, so that only the biggest balances come back.
2. A minimum days-overdue threshold, which drops the current bucket entirely.
3. A minimum dollar threshold, which drops the long tail of small balances.

For a report, the skill says that "the twenty largest balances at least one day overdue" is the useful shape and that it always fits. If the owner really needs every line, Claude should pull the detail report per customer rather than asking for the whole book at once.